**New admin here. What has to be switched on before our people can put a cost code on a chat that isn't in a project?**

An owner of your Claude Enterprise organization needs to change a setting on the tag itself. On the tags page in claude.ai, at https://claude.ai/admin-settings/tags, the owner sets the tag's **Chats and sessions** setting to either **Optional** or **Required**.

After that, members can add the tag to a chat, or to a Claude Code or Cowork session, that isn't in a project. Those tagged chats and sessions can then be counted in Usage and Cost Analytics API reports, a capability that is in beta for eligible Claude Enterprise organizations.